**One backslash or two before `@` in `ant`? I've seen both `\@username` and `\\@username`.**

Both are correct, and the quotes inside your YAML or JSON decide which applies. The shell's quotes play no part. The `ant` CLI uses a leading `@` for file references, so in a stdin document or a structured flag value such as `--message`, you escape it to send it as text:

- With double quotes, in YAML or JSON: `"\\@username"`
- With single quotes or no quotes, in YAML: `\@username`

This Messages API call double-quotes the text, so it takes two backslashes:

```bash
ant messages create --model claude-opus-5-6 --max-tokens 1024 \
  --message '{role: user, content: [{type: text, text: "\\@username"}]}'
```